**Q: Hi all, first week with Claude in .NET. I've heard of an advisor tool and a memory tool. Are they in the C# SDK, and are they stable features?**

Both were added to the Anthropic C# SDK, and both arrived as betas. The beta advisor tool came first, in version 12.14.0 on 2026-04-09. The beta memory tool followed in version 12.18.0 on 2026-05-05.

If you want to try the two together, use 12.18.0 or later, since that is the first release that came after both additions. Versions 12.14.0 through 12.17.0 include the advisor tool but predate the memory tool, and anything older than 12.14.0 predates both. Neither tool was introduced as generally available in those releases.